**Q: For our invoice audit, the workflow run double-checks only the invoices that the first agent flagged. Isn't re-reading the clean ones wasted effort?**

Not in an audit, where the second look is meant to find what the first agent missed. In a Claude Managed Agents (beta) dynamic workflow run, parallel reading and combining give speed and coverage; reviewing every item is what raises quality. When a miss is costly (accuracy or completeness is stressed, or the job is a review, audit or research), put this in the system prompt:

```text
In a run, use one agent per invoice. Then have a second agent review every invoice, not only the flagged ones, and look for what the first one missed. Anything that fails review is redone and reviewed again.
```

Expect about one more agent per item. Leave it out for cheap or fast jobs.